The `.env` file of the self-hosted Claude Managed Agents quickstart stack holds the server API key as the value of `CMA_SERVER__API_KEY`. From the directory that contains the file, export that value along with the stack's base URL:

```bash
export ANTHROPIC_BASE_URL=http://127.0.0.1:8400
export ANTHROPIC_API_KEY=$(grep '^CMA_SERVER__API_KEY=' .env | cut -d= -f2)
```

The SDK and the `ant` CLI then read both variables. A server deployed on Kubernetes relies on the same pair of variables, and its port-forward has to keep running while you make calls.